All Too Human is the maker of Community Funding NZ, a Claude marketplace plugin that gives an AI access to a database of New Zealand community grant funders. It describes itself as a small technology company in Motueka, Te Tauihu, that builds tools for iwi, community groups and local businesses.